"Delegate the project, not the task." is the tagline of a free Anthropic workshop that is held virtually, runs for 90 minutes and is scheduled on more than one date. Although no fee is charged for the session, a participant needs any paid Claude plan in order to follow along. The full title of this workshop is "Claude Code, Level 2: From One Change to Whole Projects."